`mcp-client-2026-09-15` and `mcp-client-2025-11-20` both return a 400 error on a Claude Messages API request that has an image in an `mcp_tool_result` block, the block holding a Model Context Protocol (MCP) tool's output. The same goes for any `mcp-client` header other than `mcp-client-2026-11-21`. To continue such an MCP connector (beta) conversation, keep that header and return the assistant message unchanged. The images in the returned message count toward the request's image limits.